**When a file upload alone could lead to a session count**

Uploading certain file types could move a chat into a sandbox where Claude runs code, known as a Cowork cloud session. From then on, later days included, the chat counted as a session. Chats in Chat and Cowork unified were counted this way until the new rule of November 20, 2026 reached them, and earlier activity was left without a recount. This was the previous session rule of the Claude Enterprise Analytics API.